**As host in a Zoom Meeting SDK app for Windows, how can I pick who types the captions, take that role back later, or give it to myself?**

One method covers all three: `IClosedCaptionController::AssignCCPrivilege(userId, assign)`. The host calls it to control the privilege of typing manual captions. Set the boolean `assign` to `true` to grant the privilege and to `false` to remove it. A `userId` of 0 means the current user, so `AssignCCPrivilege(0, true)` assigns it to you. The Zoom plugin's example in Anthropic's `knowledge-work-plugins` repository wraps the call in a helper, shortened here, with `g_captionController` as the controller pointer.

```cpp
void assignCaptionPrivilege(unsigned int userId, bool assign) {
    if (!g_captionController) return;

    // userId = 0 means current user
    SDKError err = g_captionController->AssignCCPrivilege(userId, assign);
    if (err != SDKERR_SUCCESS) {
        std::cerr << "Failed to assign caption privilege: " << err << std::endl;
    }
}
```